The user profiles API, used to register end customers for request attribution, is not part of the Admin API that manages an Anthropic organization, and its authentication differs. On the Claude API, `/v1/user_profiles` takes a Developer API key or a token carrying the `workspace:developer` scope, not an Admin API key. The credential must come from a person or a service account that holds the developer role or a higher one.